**Hunting for a typo that may not exist**

A pub-trivia app has an agent write and verify 500 questions in a background job. The job fails with an error that mentions a program, and the developer assumes the generated code had a bug.

That is one of three possibilities. In Claude Managed Agents (beta), a workflow is a program the agent writes to run many agents, and a workflow run executes it. The `result` on `workflow_run.status_ended` looked like this:

```json
{"type": "error", "error": {"type": "program_error", "message": "..."}}
```

`program_error` means the workflow failed. Its code may have failed. It may have broken a rule for workflows, other than a limit. Or one of the run's threads failed or couldn't be created, and the workflow let that end the run. The developer should log `message` and read the threads' events before blaming the code.